# Design note: two access paths to GitHub Enterprise Server in Claude Tag

Claude Tag takes code requests in channels and in one-to-one direct messages (DMs). For repositories on a registered GitHub Enterprise Server host, the two places decide access differently.

**Channels follow bundles.** A bundle holds repository grants, and admins add it to workspaces and channels. In a channel, Claude works with the repositories that the applicable bundles grant, the same rule that holds for github.com. Whoever sends the message, their personal GitHub Enterprise connection has no effect there.

**One-to-one DMs follow the sender.** Here the sender's GitHub Enterprise account takes the place of the bundle's grants. A repository joins the DM session when two things are true together: that account has push access to it, and the installation of the organization's own GitHub App on the instance includes it.

Consider a repository named `billing-service` on the registered host.

| Situation | Channel | One-to-one DM |
|---|---|---|
| Granted in the channel's bundle; sender has no push access | Available | Not added |
| In no bundle; sender's connected account has push access; app installation includes it | Not available | Added |
| In no bundle; sender has push access; app installation omits it | Not available | Not added |

An admin therefore fixes a channel problem by editing the bundle. A DM problem is fixed on the instance, in the sender's repository permissions or in the app's installation.